Three dollars seemed like plenty to a tabletop game designer who only wanted to generate a few sample tavern rumors with the Claude API before committing to a full dungeon-master helper. His plan was to load that amount and see how far it went.

The Claude Console sets the floor higher: the smallest credit purchase for the Claude API is $5 USD. Credits are bought on the Billing page of the Console at `platform.claude.com/spending/billing`, so his test budget needs to be at least $5. He can't skip the purchase by waiting for a sign-up bonus, because new accounts include no free credits and the API has no free tier or self-serve trial. If he holds a Claude Max, Ultra, or Team plan, he can claim its included monthly API credits instead of buying.